**The Adobe Experience Manager plugin for Claude only handles page text, right? Images are still a manual job?**

No, images and other assets are covered as well, according to the plugin's listing in the Claude marketplace. The listing says the Adobe Experience Manager (AEM) plugin can search for assets and generate renditions of assets in AEM. It gives these examples of asset work:

- resizing or converting an image
- finding and applying Smart Crop
- creating a channel-specific rendition for social and marketing channels

The listing presents these alongside the plugin's page and content fragment features, and says that they too are requested by describing what you need instead of navigating the AEM user interface.